**Same tools, different order, empty cache**

Imagine a backend that assembles its tool list in a different order on each call to the Claude API. No definition was added or removed, yet cached tools, cached system prompt and cached conversation are all lost each time, because tools render first and their bytes no longer match. Routing the conversation to another model has an equally complete effect. These two cases, tool-definition changes and model switches, are the only ones that rebuild the entire prompt cache regardless of which model is in use.